**Why a registered callback never runs**

A hook registered with the Claude Agent SDK can stay silent for several reasons. The agent may have reached its turn limit, in which case hooks may not fire; the option involved is `max_turns`. The filter pattern may be aimed at the wrong value: a `SubagentStop` hook is filtered by agent type and a `PreToolUse` hook by tool name, so the matcher must target that value. Or the capitalization may be off, because writing `preToolUse` in place of `PreToolUse` gives an incorrect event name.